The Seats control in Claude Enterprise is where a Primary Owner or Owner adds capacity. After logging in, they click the pencil icon under Seats, enter the new seat counts, review, and click "Upgrade" to confirm. New seats are prorated. To assign people to seats, use "Add member," or "Bulk add" for multiple users, enter the email address, set a role of User, Admin or Owner, and send the invite.